There is one chance per decision to contest a refused plugin version or a rejected plugin submission in Anthropic's directory, and it belongs to a member who can edit the plugin. Some decisions carry a deadline, which is displayed on the plugin's page in the developer portal at claude.ai/directory/manage. That page is also where the appeal is offered, as **Appeal this decision**. When the option isn't there, contacting Anthropic is the next step.